Spot instances keep costs low for a sports-recap generator, but they can vanish at any instant, including while renewing a league's Claude credentials. The replacement machine can't tell whether the stored token was already sent.

Anthropic's full refresh sample for Linked billing in Claude Platform OAuth (a Beta Service) covers this. Before the refresh token leaves the process, the sample marks the stored tokens `on_hold`, so a crash can't lead to a second send. The field is `onHold` in TypeScript, Java and PHP, and `OnHold` in C# and Go. The Python record declares it this way:

```python
on_hold: bool = False  # True: the refresh token might have been used
```

The sample also holds a lock for each customer, from reading the stored tokens until the new ones are stored. That lock doesn't reach other replicas. A generator running on several machines has to add a lock that all of them share.